**Handing work to a sister company's automation**

An online furniture shop and its sister logistics company are separate Claude organizations with one owner. After the shop's agent updates the catalog, its script fires the logistics team's Claude Code routine, using the token that the team shared. The script runs in a `limited` cloud sandbox on Claude Managed Agents (beta, header `managed-agents-2026-04-01`).

For a request that triggers a Claude Code routine, the routine's token counts as the key. This token belongs to an organization other than the session's, so the request is restricted and fails with 403. It fails even if the shop trusts the logistics organization.

The error reaches sandboxes in stages from December 14, 2026, so the trigger may keep working for a while. The shop's developer should still move the triggering request out of the sandbox.